A gym-workout coaching app has had a broken Amazon S3 bucket for two days, and the ticket sits at low priority because someone assumed Anthropic would park the data on its own side in the meantime.

No such safety net exists. Under Enterprise Frontier Safeguards (EFS, in beta) with customer-owned storage, Sealed Safety Data that Anthropic can't write to the bucket is not redirected to Anthropic-managed storage. Anthropic retries the writes, but only for a limited time.

There is also a deadline. On Claude Platform, whatever Anthropic hasn't recovered is deleted about 72 hours after that Sealed Safety Data was sent, so the oldest data here has roughly a day left. On Claude Platform on AWS the time can be shorter, and the Anthropic account team should be told as soon as the failure is noticed. This team should restore the bucket and report the outage now.